# Worked example: scopes for moving content in Zoom

A developer is planning a Zoom app with two jobs: bring a team's chat history over from another vendor, and hand some Zoom clips to a new owner. The classic OAuth scope reference in the Zoom plugin for Claude (anthropics/knowledge-work-plugins) shows which scope, or named permission, carries each API.

**Importing the history.** The scope `chat_migration:write:admin` exists to migrate chat history from another vendor. Its five APIs migrate a chat channel, channel members, chat messages, chat message reactions, and 1:1 conversation or channel operations.

**Looking up the results.** To learn the migrated Zoom user IDs and migrated Zoom channel IDs, the developer adds `chat_migration:read:admin`, which holds exactly those two lookups.

**Finding the clips.** `clips:read` offers List all clips, Get a clip, Download a clip, List clip comments and Get collaborators of a clip.

**Changing the owner.** `clips:write` handles uploads (a clip file, multipart files, and initiating and completing a multipart upload), soft deletion of a clip, comment deletion and removing a collaborator. It has no ownership API. Transfer clips owner appears only in `clips:write:admin`, which otherwise matches `clips:write`.

**Checking the transfer.** Transfer task status check is listed under `clips:read:admin`, which also includes everything in `clips:read`, so the developer can pick the admin read scope alone.

The final selection is:

```
chat_migration:write:admin
chat_migration:read:admin
clips:read:admin
clips:write:admin
```